Asked where adjudicated claims live, a claims supervisor can only name the vendor software that her staff log into each morning. She has never seen a table name and assumes her answer is useless.

It is enough to proceed. According to the LOAD-CLAIMS guide of the fraud-detection skill in anthropics/healthcare, Facets, QNXT, HealthEdge/HealthRules, Epic Tapestry, Availity and Plexis all sit on a SQL database. Claude therefore asks for a read connection to that database and starts from the platform's known claim and line tables. In Facets, those are `CMC_CLCL_CLAIM` and `CMC_CDML_CL_LINE`. In QNXT, they are `claim` and `claimdetail`. If the supervisor doesn't know the table names for her platform, the guide has Claude run a web search for "<product> data dictionary claims tables", with the product's name filled in.